Data for a chart can arrive by three routes. A user may paste or upload it, in which case it is parsed into a pandas DataFrame and prepared as needed through type conversions and null handling. It may already exist from an earlier analysis in the same conversation, and then it is reused. It may also need querying, and when a data warehouse is connected Claude writes the query, runs it and loads the results into a DataFrame. These instructions come from create-viz, a skill in the Data Analyst plugin of Anthropic's knowledge-work-plugins repository.